`RunOne` does not exist in the Go SDK for Claude Managed Agents self-hosted work. A Go worker woken by a webhook claims items with a work poller and then calls `worker.HandleItem` once for each `poller.Next()` item. These options give a non-blocking poller that stops when the queue is empty and leaves stopping the item to the handler.

```go
poller := environments.NewWorkPoller(ctx, client, environments.WorkPollerOptions{
	EnvironmentID:      environmentID,
	EnvironmentKey:     environmentKey,
	BlockMs:            param.Null[int64](),
	ReclaimOlderThanMs: param.NewOpt[int64](2000),
	Drain:              true,
	AutoStop:           param.NewOpt(false),
})
```